Jasper, a plugin for Claude in the Claude Marketplace, includes four GEO tools among its 12 tools. Their names are `get-jasper-geo-analyses`, `get-jasper-geo-run`, `get-jasper-geo-recommendations` and `get-jasper-geo-trends`, and all four share the prefix `get-jasper-geo-`. GEO also appears in the plugin's description, where the listing mentions agents for GEO and multi-language translation.